Before rolling out Claude Cowork to five departments, an IT administrator named Wei assumes he must design a separate setup for each from nothing. His list covers sales, product, legal, operations and facilities.

Much of that work already exists. Anthropic publishes ready-made plugins for common roles, including Sales, Product, Legal and Operations. A plugin is a bundle of skills and connectors, and each ready-made one pairs the connectors that a role relies on with skills for that role's core workflows. Four of Wei's departments therefore have a published starting point. For facilities, he can browse more plugins or ask Claude to find plugins for that role. Building a plugin from scratch is the option for when the ready-made plugins don't have what is needed.